# Questions and Answers: Anthropic's Case for Claude in Government

**Who uses Claude in the public sector?**
Anthropic says local governments, national agencies, and international institutions rely on it.

**What staffing problem does Anthropic say Claude addresses?**
In Anthropic's words, "Government teams have more work than headcount allows." Claude is presented as added capacity for document review, research, drafting, case processing, and coding. Teams can review its reasoning before they make a decision.

**What is the budget argument?**
Anthropic holds that keeping old systems running absorbs most government IT spending. It says Claude reads, documents, and rewrites legacy codebases in modern languages, which restarts stalled modernization and moves budgets from maintenance toward new outcomes.

**How long does approval take?**
Anthropic says capabilities reach the mission in weeks, not years. Its explanation is that Claude for Government, its product for U.S. agencies, is delivered through a FedRAMP High authorized environment, so an agency starts from an assessed package and not from zero. Amazon Bedrock and Google Cloud Vertex AI are additional ways to reach Claude.

**Can Claude be built into government software?**
Yes, according to a use case that Anthropic presents. Agentic features built on Claude check applications against local code, draft decisions, and record every step for audit. A person reviews the work before anything is sent to the applicant.

**Does Claude decide who is eligible for benefits?**
Not in Anthropic's resident-services use case. There, a plain-language assistant handles questions on food assistance, health coverage, and housing support around the clock, and it passes eligibility decisions and incomplete cases to a caseworker.